**Troubleshooting: fast mode requests return `429`**

*Symptom.* Messages API requests to Claude with `speed: "fast"` come back with a `429` error.

*Cause 1: the fast mode rate limit is used up.* Fast mode, Claude Platform's higher-throughput speed setting, has a dedicated rate limit, counted apart from standard rate limits. Spare standard capacity does not show that fast capacity remains. The `429` carries a `retry-after` header that says when capacity is available. These response headers report the current state:

- `anthropic-fast-input-tokens-limit` and `anthropic-fast-output-tokens-limit`: maximum tokens per minute
- `anthropic-fast-input-tokens-remaining` and `anthropic-fast-output-tokens-remaining`: tokens left
- `anthropic-fast-input-tokens-reset` and `anthropic-fast-output-tokens-reset`: time when the limit resets

The Rate limits page in the Claude Console also lists fast mode limits.

*Cause 2: another model is drawing on the same allowance.* Where a platform offers fast mode for both Claude Opus 5.6 and Claude Opus 5.5, the two models share one fast mode rate limit. A busy Claude Opus 5.6 workload can thus use up capacity that a Claude Opus 5.5 workload expected to have.

*Cause 3: usage rose too sharply.* Fast mode has ramp limits of its own. Following a steep jump in fast mode traffic, requests can receive a `429` although the organization is still below its fast mode rate limit. A recent spike combined with tokens left in the `-remaining` headers points to this cause.

*Platform note.* On Claude Models on Google Cloud (Google managed), rate limits and quotas are managed by Google Cloud.